When someone asks to delete a file from a Claude project and the request fails, the failure appears in the activities returned by the Claude Compliance API endpoint `GET /v1/compliance/activities`. The entry carries `claude_project_id`. The file that was not deleted is identified by a tagged ID such as "claude_file_01HX..." in `claude_file_id`, but code should allow for that field being absent or null. The type of such an entry is `claude_project_file_deletion_failed`.

```json
{
  "type": "claude_project_file_deletion_failed",
  "claude_project_id": "claude_proj_01HX...",
  "claude_file_id": "claude_file_01HX..."
}
```

Fields such as `actor` are omitted from this excerpt.